**How long you have to return a programmatic tool result**

About 4 minutes is the limit for answering a tool call that Claude's code makes during programmatic tool calling on the Claude API. Part of that allowance is already spent when the paused response arrives, since the clock begins at the moment the script in the code execution container calls the tool. A client that schedules its work by the container's `expires_at` value can be late, because that timestamp comes after the cutoff. Once the limit passes, the pending call raises a `TimeoutError` within the script.